**Q: We have a helper that returns `MessageCreateParams`. A teammate says we can reuse it unchanged for the Message Batches API in the Anthropic Rust SDK. True?**

Not true. A request inside a Message Batch takes its own parameter type, `BatchCreateRequestParams`, and not `MessageCreateParams`. Your batch path needs a helper that builds the batch type. It comes from `anthropic::types::messages::batches` and has a builder on which you set the model, the messages and the output token limit:

```rust
use anthropic::types::messages::batches::BatchCreateRequestParams;

let params = BatchCreateRequestParams::builder()
    .model("claude-opus-5-6")
    .messages([MessageParam::user(prompt)])
    .max_tokens(16000)
    .build();
```

Here `prompt` is the user's text, and `MessageParam::user` turns it into a user message. Build one such value for each request in the batch, then attach it to a `BatchCreateRequest` through `.params(params)`.